**Choosing a prompt caching approach in the Claude Rust SDK**

Prompt caching on the Claude API is controlled by cache control markers. In the beta Rust SDK (crate `anthropic`), you make two decisions: where the marker goes and which TTL (time to live) it carries.

*Is the content you want cached a long system prompt?* Put the marker on that block. Wrap the prompt in a `TextBlockParam`, attach `CacheControl::ephemeral()`, and hand it to the `system` setter inside an array.

```rust
use anthropic::types::messages::{CacheControl, TextBlockParam};

let system = TextBlockParam::new(long_system_prompt).cache_control(CacheControl::ephemeral());
let message = client.messages().create(params.system([system])).await?;
println!("Read from cache: {:?}", message.usage.cache_read_input_tokens);
```

Here `client` comes from `Client::from_env()?`, `params` is a `MessageCreateParams`, and `long_system_prompt` is your prompt text.

*Would you rather not pick a block?* Put the marker on the request. With this form, caching extends up to the last cacheable block.

```rust
let params = params.cache_control(CacheControl::ephemeral());
```

*Do you need a 1-hour TTL?* Pass `CacheControlEphemeral::new().ttl(CacheControlEphemeralTtl::OneHour)` as the cache control value.

| Need | Rust call |
|---|---|
| Cache a long system prompt | `TextBlockParam::new(...).cache_control(...)`, then `params.system([system])` |
| Cache through the last cacheable block | `params.cache_control(CacheControl::ephemeral())` |
| One-hour lifetime | `CacheControlEphemeral::new().ttl(CacheControlEphemeralTtl::OneHour)` |

Whichever placement you choose, the response tells you how many tokens were served from the cache. That count is the `cache_read_input_tokens` field of `message.usage`.